**Model graders**

A model grader uses another AI model to assess the quality of an output during prompt evaluation. It works by making an additional API request whose job is to evaluate the original output. Claude Academy's Claude with Amazon Bedrock course describes this approach as highly flexible and lists five things it can assess:

- Response quality
- Quality of instruction following
- Completeness
- Helpfulness
- Safety